**Invalid vault credentials at runtime**

An invalid vault credential does not halt a Claude Managed Agents (beta) session. A vault is the store that holds secrets for sessions, and its contents are first put to the test while a session runs. If a credential turns out to be bad, it surfaces as an authentication error or a downstream error. That error is emitted during the session, and the session is free to continue.